Each suggested contract change is written up the same way: it identifies the clause by section reference and name, quotes the existing text exactly, proposes new wording, explains why in a sentence or two, ranks its importance, and names an alternative position if the primary edit is rejected. The last three fields look like this:

```
**Rationale**: [1-2 sentences explaining why, suitable for external sharing]
**Priority**: [Must-have / Should-have / Nice-to-have]
**Fallback**: [Alternative position if primary redline is rejected]
```

Together with Clause, Current language and Proposed redline, they form the six-field redline format of the `/review-contract` skill in the Legal plugin of Anthropic's knowledge-work-plugins repository.